**Why is my saved thinking text only the last few words?**

I'm fairly new to streaming with the beta Claude Messages API. Every time a `thinking_delta` comes in, I overwrite my variable with its `thinking` value, since I figured each event had the full text so far. What I end up with is a fragment.

**Answer:** Each `thinking_delta` holds only the incremental text for its content block, not the running total. To assemble the block's full `thinking` value, concatenate the `thinking` strings of successive `thinking_delta` events. Take these two deltas for the same block:

```json
{"type": "thinking_delta", "thinking": "First, compare ", "estimated_tokens": null}
{"type": "thinking_delta", "thinking": "the two dates.", "estimated_tokens": null}
```

Joined in order, they give `First, compare the two dates.` Change your handler to append instead of replace.